**Labeling a Claude Code session so it is easy to find again**

To come back to a Claude Code conversation by a readable label, assign the label when the session starts. It is then listed in `/resume`, shown in the terminal title, and accepted by `claude --resume <name>`. The flag that assigns it is `--name`, with the short form `-n`:

```bash
claude -n "my-feature-work"
```

If the session is already running and needs a different label, use `/rename`. Besides changing the name mid-session, that command puts the name on the prompt bar.